A director should grasp the event within one minute, and an engineer should be able to verify every claim in the report. That two-part standard governs the postmortem PDF in the "Ship Your First Managed Agent" workshop sample from anthropics/cwc-workshops. It is written into the skill called postmortem-report, which supplies no template and has the agent construct the PDF on its own in its sandbox.